**`/v1/messages/count_tokens` returns no `input_transformations`**

`/v1/messages/count_tokens` checks replayed thinking blocks on Claude models with preserved thinking (Claude Fable 5.2 and Sonnet 5.5+ among them), but its response has no `input_transformations` array. That array is the top-level field in which a `/v1/messages` response lists one entry per affected thinking block. Without it, the Claude API's count endpoint can answer whether anything in a conversation is broken and where, through its 400s in `error` mode. It cannot answer how many thinking blocks were dropped.